**`deployments.run`, `deployments.pause` and `deployments.unpause`**

These three IAM permissions each guard a single route on Claude Models on Google Cloud (Anthropic managed):

| Permission | Route |
| --- | --- |
| `deployments.run` | `POST /v1/deployments/{deployment_id}/run` |
| `deployments.pause` | `POST /v1/deployments/{deployment_id}/pause` |
| `deployments.unpause` | `POST /v1/deployments/{deployment_id}/unpause` |

None of these routes is authorized by `deployments.update`, which covers only `POST /v1/deployments/{deployment_id}`. The predefined roles `roles/claude.user` and `roles/claude.admin` include all three, and `roles/claude.viewer` includes none of them.